**Q: Claude Opus 5.5, coding agent. How much quality does each effort level buy?**

Effort is the setting that trades cost for intelligence on a single model. Anthropic measured Claude Opus 5.5 working alone on its internal agentic-coding benchmark of 370 repository tasks:

| Effort | Attempts solved | Cost per attempt |
| --- | --- | --- |
| `low` | 74.8% | $0.35 USD |
| `medium` (default) | 86.6% | $0.84 USD |
| `high` | 88.4% | $1.38 USD |
| `xhigh` | 91.1% | $4.11 USD |

The largest gain comes between `low` and `medium`. The `medium` and `high` rows rest on five attempts per task, while `low` and `xhigh` had one attempt per task, with 369 of the 370 tasks scored at each.